Deployment, databases, monitoring, and version control are handled in many development setups through command line tools, and these are the areas Anthropic says Claude Code connects with. The stated intent is that developers gain no extra interface to manage; Anthropic describes Claude Code as building on the stack a developer already uses and enhancing it.